Small calls from Claude to an AWS service succeed, but a 3 MB payload to the same non-S3 service fails with HTTP 502 every time. Sofia, a machine learning engineer, suspects a permission problem until CloudTrail shows a clean sign-in.

Body size is the issue. With Claude Tag's federated agent access, Agent Proxy signs requests using the AWS role's credentials. When a request has no `x-amz-content-sha256` header, Agent Proxy hashes the body before signing and refuses a body over 1 MB (1,048,576 bytes). The AWS CLI and SDKs add that header for S3 but usually not for other services.

Sofia has three options. She can keep the body under 1 MB. She can have Claude send the header itself, for example with `curl`:

```
x-amz-content-sha256: <hex SHA-256 of the body>
```

For large data, she can upload to S3 and pass a reference instead.